An `allowed_domains` list, set on a web search or web fetch tool in a Claude API request to name the domains Claude may reach, does not override what the organization blocks. Domain restrictions configured for the organization in the Claude Console apply together with the request's own. If the list includes a domain that the organization has blocked, the API rejects the request with a `400` error, and the error names the entries that conflict.